Still paying full price for Claude after being approved as a nonprofit? One more step is required. Team customers need an owner, logged in under the verification email address, to apply nonprofit pricing; if the verifier lacks the owner role, it must be granted beforehand. Enterprise customers go through Anthropic support. Until that step is done, approval for Claude for nonprofits leaves an existing account's price unchanged.